**Why a server with `capabilities.tasks` may show no Tasks tab**

Advertising `capabilities.tasks` brings up the MCP Inspector's **Tasks** tab on a legacy-era connection, but it is not what the Inspector checks on a modern-era one. Tasks are the feature that changes most between legacy MCP and the 2026-07-28 revision that defines the modern era, where they became an extension. A modern server gets the tab by advertising that extension, which is specified in SEP-2663 and identified as `io.modelcontextprotocol/tasks`.